A staff accountant is about to ask Claude Code to fix a leftover balance from token swaps and wants her answers ready before she starts. What will she need to supply?

With `tres-asc845-swap-reprice-skill` from the TRES Finance plugin, two inputs are mandatory. One is the target ERP account, meaning the clearing account to zero out, given by name or ID (for example "Swaps Clearing Account", NS #818). The other is the transaction scope: either a date range, expressed as `timestamp_Gte` / `timestamp_Lte`, or specific transaction hashes. She must also approve before any mutations are executed.

The skill additionally asks for optional activity tags, for the currency, which defaults to USD, and for the mode. Dry-run mode only previews the repricing, while execute mode goes on to apply it after her confirmation.